**Making a plugin policy scan block the job**

By default, a plugin that fails the Claude-based policy review in anthropics/claude-plugins-community's scanner produces warning annotations, and the job does not fail. A maintainer who wants a hard block can have the job fail on any `passes:false` verdict. The same switch also fails the job for "not assessed" entries, meaning ones that could not be reviewed. The switch is the `scan-plugins` action's `fail-on-findings` input, which is `false` unless changed:

```yaml
          fail-on-findings: "true"
```